Rafael handles finance operations for an agency that runs Claude workloads for retail brands. A request made for one brand is refused with HTTP status 403, and he wants to know whether the brand never gave permission to be charged or whether an earlier permission ran out.

The Claude API returns the error code `user_profile_billing_not_authorized`, with HTTP status 403, in both of those situations. A user profile is the record of an end customer that a request can name. The error occurs when the customer that the request's profile represents has not authorized the caller to bill them, or when the authorization that the request's credential uses has ended.

The response does not say which of the two applies. Rafael cannot settle his question from the error alone, so he has to consider both: whether the brand authorized billing, and whether the credential's authorization has ended.